`aws_profile` and `aws_account_id` together govern AWS credentials in the Anthropic Terraform provider, on `platform = "aws"` (Claude Platform on AWS) and on `platform = "bedrock"` (Claude Managed Agents on Amazon Bedrock). The first names a profile whose credentials sign the provider's requests; the other possible source is the default AWS credential provider chain. The second names the account those credentials have to belong to, and any mismatch stops the provider.

```hcl
provider "anthropic" {
  platform       = "aws"
  aws_region     = "us-west-2"
  aws_account_id = "123456789012"
  aws_profile    = "infra"
  workspace_id   = "wrkspc_01AbCdEf23GhIj"
}
```